**`canUseTool` and clarifying questions (Claude Agent SDK)**

The `canUseTool` callback (`can_use_tool` in Python) is passed in the query options of the Claude Agent SDK, and it receives more than tool approval requests. When Claude calls `AskUserQuestion`, its tool for asking the user clarifying questions, the callback is triggered with the tool name set to `AskUserQuestion`. Registering the callback is therefore step one in handling those questions. In Python:

```python
from claude_agent_sdk import ClaudeAgentOptions


async def handle_tool_request(tool_name, input_data, context):
    # tool_name is "AskUserQuestion" when Claude asks a question
    ...


options = ClaudeAgentOptions(can_use_tool=handle_tool_request)
```